The Zoom Rivet multi-client pattern, an example in the rivet-sdk skill of the partner-built Zoom plugin in Anthropic's knowledge-work-plugins repository, gives this advice in its operational notes: "Keep ports unique and explicit in documentation and deployment configs." The ports in question are those of the chatbot client and the Team Chat client. The example's own fallback values already differ, with 4001 for the chatbot and 4002 for Team Chat.